**Finding out why a page action failed in browser use**

A button click produces no visible change, and Claude needs to know whether a request went out or an error was logged. Two optional members of the Claude API's browser use tool (`browser_toolset_20260801`) supply that evidence, provided you have enabled them, since neither is on by default. Request details (method, URL, status, MIME type, timing) come from `read_network`. Log, warning and error output comes from `read_console`. Your executor returns one line for each entry and includes only the tab's activity since the previous read.